**Two documents attached, but I only set `Citations` on the first**

*I assumed the second one would inherit the setting since they sit in the same message. Claude API, C# SDK. Wrong?*

Citations are turned on per document, so set the property on every `DocumentBlockParam` that you want Claude to be able to cite:

```csharp
new DocumentBlockParam
{
    Source = new PlainTextSource("Trains leave hourly."),
    Title = "Timetable",
    Citations = new CitationsConfigParam { Enabled = true },
},
new DocumentBlockParam
{
    Source = new PlainTextSource("Tickets are sold on board."),
    Title = "Fares",
    Citations = new CitationsConfigParam { Enabled = true },
},
```

A `SearchResultBlockParam`, the block for a search result, carries its own `Citations` property too. There you can use the shorter target-typed form, `Citations = new() { Enabled = true }`. All of these blocks go in the user message's `List<ContentBlockParam>`.